**Keeping requests small in a long agent loop**

An agent that calls tools over many turns on the Claude Messages API repeats work each time: the growing conversation is uploaded, validated and tokenized anew. A long chat has the same pattern. To hold request size down and keep time to first token lower and more even while history accumulates, let the server hold the earlier messages briefly. The beta feature for this is the message thread, used through the `thread` field on `POST /v1/messages`.